Automated security scanning for custom Skills is an opt-in feature for Claude Enterprise organizations. It applies to two products, claude.ai and Claude Cowork, and it leaves out the Claude API. To enable it, open **Organization settings** in claude.ai, go to the Policy settings page at https://claude.ai/admin-settings/plugins/policy, and turn on **Plugin security scanning**.